**Deleting the hand-written filter**

Ravi inherited a real-estate chatbot whose code inspects every incoming piece of Claude's reply, checks its kind, and discards most kinds to keep only the words. The chain of conditions is long, and the app only ever shows text.

That code parses by hand the events from `messages.create(stream=True)` in the Claude Python SDK. The alternative is `client.messages.stream()` with `stream.text_stream`. It automatically filters out everything except the actual text content, which is usually what an app needs for displaying responses to users.

Keeping the existing `client`, `model` and `messages` variables, Ravi replaces the filter with this:

```python
with client.messages.stream(
    model=model,
    max_tokens=1000,
    messages=messages
) as stream:
    for text in stream.text_stream:
        print(text, end="")
```

Because `text_stream` yields text only, events such as MessageStart and ContentBlockStop do not appear in this loop.